Parents use a school-lunch app whose agent places weekly orders on the caterer's site. The developer's script opens the "Meal size" dropdown, guesses where "Large" appears, and clicks there. It often misses.

The browser use tool (`browser_toolset_20260801`) on the Claude API avoids the guesswork with its `form_input` member, which sets a form element's value directly. Its `target` is a `RefTarget`, meaning an element reference such as `ref_2` from `read_page` or `find`, and not a coordinate.

The `value` may be a `string`, `number`, or `boolean`. For the dropdown, a supported model such as `claude-sonnet-5-5` passes either the option's value or its visible text, `"Large"`. For the "Add fruit" checkbox, it passes a `boolean`. The application's executor, the code that drives the browser, applies the change. Placing the order is a purchase, so the executor should get a human's confirmation first.